**A friend on Claude Pro says the Excel and PowerPoint add-ins talked to each other right away. I'm on a Team plan and nothing happens. What switch am I missing?**

The switch is "Let Claude work across files", found in Settings inside each Claude for Microsoft 365 add-in (Excel, PowerPoint, Word, and Outlook). It turns on cross-app mode, in which Claude reads from one app and edits another. Your friend had it working because Pro and Max plans have the toggle on by default, while Team and Enterprise plans start with it off. The toggle is per-device, so enable it in every host you want to coordinate from. On Team and Enterprise plans, an organization owner also controls whether members can use the capability at all.